**Q: Beyond news, what documents and data does Bigdata.com for Claude actually cover? I work mostly from regulatory filings, some outside the US.**

According to its Claude marketplace listing, Bigdata.com includes the SEC forms 10-K, 10-Q and 8-K, and it adds filings from 50+ countries, which matters for non-US work. The same listing names four other kinds of content: earnings call transcripts, broker research, 30+ years of fundamentals, and sentiment signals. Fundamentals, then, reach back more than three decades by the listing's account. An analyst covering a mix of American and foreign companies would find both SEC filings and filings from dozens of other countries listed as part of the Bigdata.com corpus.